An administrator can still change who may use an organization-owned plugin during an outage of a Claude Enterprise organization's customer-managed encryption key, even though uploads and archive downloads fail at that time. Reading, setting, and removing that access, for one group or for the entire organization, goes through the Plugins API's installation settings, which keep operating normally.